**Q: Our OAuth authorization server isn't an MCP server. Does it belong in the routes of a Claude Enterprise MCP tunnel?**

A: Sometimes. Routes, the name-to-URL pairs that tell the tunnel stack which servers to reach, should point only to MCP servers that require OAuth. The one addition is their authorization server, if sign-in needs it.

That server needs its own route, for OAuth sign-in through the tunnel, in either of two cases:

- It's inside your network.
- Its source-IP allowlist blocks Anthropic.

With Helm, add it under `gateway.config.routes` in `values.yaml` by the same rules as any other route: a name of lowercase letters, digits, and hyphens, and a `scheme://host:port` URL with no path. An MCP server that doesn't require OAuth shouldn't get a route.